**Q: I figured seasonality in the inventory-planner skill means purely calendar patterns, summer versus winter. Things like a supplier closing for two weeks aren't covered, are they?**

They are covered. The inventory-planner skill in Anthropic's Small Business plugin says "Seasonality is not only the calendar" and tells Claude to ask about and record four kinds of known events: a coming big job, contract or event that will draw down stock; a planned promotion or sale; an announced vendor price increase, which sometimes justifies buying early; and a vendor shutdown, since many suppliers close for a stretch and lead times double around it. Each is a one-time adjustment applied to specific items and is always labeled as owner-supplied rather than computed.